After a server-side fallback on the Claude API, where another model takes over a refused request, an application has two jobs. It must read the response, whose contents are defined both with streaming and without it, and it must know what to send back on the following turn. Claude Platform describes both jobs under the heading Server-side fallback responses.